**Q: I'm poking around the retail API code in anthropics/commerce-agents and trying to find where storefront memory gets saved, and where the portal dashboard's numbers come from. Which files?**

Storefront memory is handled in `api/main.py` of the retail example. It holds a file-backed memory store that lives at `data/.memory-store.json`. The same file also contains the product-detail enrichment and the route behind the add-to-cart button. For the merchant portal's overview, look at `api/merchant.py`, which supplies the overview's KPI trends and its insight cards. Both paths are relative to `examples/retail`.